An environment key in self-hosted Claude Managed Agents has power over every session in its environment: it can read their events and post tool results to them. Since code that an agent runs can call the server with whichever credentials its sandbox contains, the key must stay out of the sandbox, and every session needs a sandbox of its own. Both the getting-started stack and the stack for deploying on Kubernetes are built this way.